The Rivet Video SDK workflow in the Zoom plugin's rivet-sdk skill (anthropics/knowledge-work-plugins) proceeds in three steps using `VideoSdkClient`. It creates, lists and manages sessions. It then manages the recording, BYOS (bring your own storage) and report endpoints. Finally, it reacts to session and recording webhooks. Among the risks that the skill lists is ignoring field changes in the recording and BYOS endpoints after upgrades.